**Q: Binder Gauntlet is installed on our GPU machine. How do I make sure all the design tools work before launching a real run?**

That is step 2 of Route A (Claude Code on a GPU machine you control). It takes 10 to 20 minutes the first time, mostly spent correcting `TOOLS.md`, the file that says how to call each tool. Create a working folder outside the repository, start Claude Code there, and add `TOOLS.md`, `target/` and `controls/`. Then paste:

```
Before we start, check my setup. Confirm this folder holds target/ (with README.md, construct.fasta
and at least one structure file), controls/ and a filled-in TOOLS.md, and list anything missing.
Then run nvidia-smi and the smoke test TOOLS.md gives for each tool, one at a time. Show me a short
table of the GPU and each tool (OK, or failed with the first error line), then stop.
```

The guide says not to continue until every tool in `TOOLS.md` has responded on that machine.